**What to actually type**

Kenji, a product director at a developer tools company, typed "summarize our feedback" and wasn't sure the request said enough. His evidence sits in a folder of exports, a Slack channel and Zendesk, and his roadmap lives in Linear.

Claude Cowork handles this with one detailed prompt. Kenji points Claude at the folder, adds a connector for each tool Claude should use, and enters:

```
Read this folder plus the #product-feedback Slack channel and the open Zendesk tickets tagged feedback. Cluster everything into 5 to 7 themes, count how often each shows up and how severe it is, pull the best verbatim for each, flag which map to a Linear roadmap item versus net-new, and write a one-page Voice of Customer brief for roadmap review.
```

A verbatim is a customer's exact quote, and net-new means not yet on the roadmap. The prompt names the inputs, the ranking criteria, the comparison and the deliverable. It works without the Product Management plugin.